**`enabled_events` and `url` in `anthropic_beta_organization_webhook`**

`enabled_events` and `url` are two read-only attributes of the `anthropic_beta_organization_webhook` data source, which represents an organization-owned webhook endpoint in the Anthropic Terraform provider (public beta). The first, `enabled_events`, is a Set of String that holds the event types delivered to the endpoint. The second, `url`, is the HTTPS URL that deliveries are sent to, and its type is String, marked Sensitive.